The infringement-triage skill, part of the ip-legal plugin in Anthropic's claude-for-legal GitHub repository, treats its design patent triage mostly as a request for materials and a frame for the analysis. The skill's stated reason is that Claude cannot directly see the patent drawings or the accused product. It therefore tells Claude to ask the user to paste or attach three things: the patent drawings (all figures, including any broken-line disclaimers), photos of the accused product taken from comparable angles, and any prior art designs the user is aware of.